`ExternalKey` is the object returned by the Claude API endpoint `POST /v1/organizations/external_keys`. Its fields are `type` (`"external_key"`), `id`, `attachment`, `created_at`, `updated_at`, `display_name`, `geo`, `provider_config` and `user_profile_id`. The `id` is a tagged ID prefixed `ekey_`, or, on Claude Platform on AWS, an AWS KMS key's ARN.

```json
{
  "id": "ekey_01SDCCSbTxrXDpWc1phhtcfK",
  "attachment": { "type": "attached" },
  "created_at": "2024-10-30T23:58:27.427722Z",
  "display_name": "prod-us-key",
  "geo": "us",
  "provider_config": {
    "kms_arn": "arn:aws:kms:us-east-1:111122223333:key/abcd1234-5678-90ab-cdef-000011112222",
    "type": "aws",
    "region": "us-east-1",
    "role_arn": "arn:aws:iam::111122223333:role/anthropic-cmek"
  },
  "type": "external_key",
  "updated_at": "2024-10-30T23:58:27.427722Z",
  "user_profile_id": "uprof_01SDCCSbTxrXDpWc1phhtcfK"
}
```